Claude in Slack has three changes listed under Claude Tag in the Claude Code 2.1.299 changelog. It can delete a canvas it created in a channel when someone asks it to. When it corrects a message it got wrong, it edits the message in place and adds a short "Edited" note instead of striking through the old text. It also joins channels with more than 100 members quietly, with no intro message.